**Planning memo: changing model or cloud while keeping structured outputs**

Before a service that relies on structured outputs moves to another Claude model or another cloud, two lists need checking. Structured outputs make Claude's responses follow a schema, which the developer supplies as a JSON schema or as a type in their programming language.

**Is the target model supported?**

| Family | Supported model IDs |
|---|---|
| Opus | `claude-opus-5-6`, `claude-opus-5-5`, `claude-opus-5`, `claude-opus-4-8`, `claude-opus-4-7`, `claude-opus-4-6`, `claude-opus-4-5-20251101` |
| Sonnet | `claude-sonnet-5-6`, `claude-sonnet-5-5`, `claude-sonnet-5`, `claude-sonnet-4-6` |
| Haiku | `claude-haiku-5-5`, `claude-haiku-4-5-20251001` |
| Fable | `claude-fable-5-2`, `claude-fable-5-1`, `claude-fable-5` |
| Mythos | `claude-mythos-5-2`, `claude-mythos-5-1`, `claude-mythos-5`, `claude-mythos-preview` |

Two of the IDs end in a date: `claude-opus-4-5-20251101` and `claude-haiku-4-5-20251001`.

**Is the target platform supported?** Seven platforms are, and the feature's status is stable on each of them:

- Claude API
- Claude Platform on AWS
- Amazon Bedrock
- Amazon Bedrock (bedrock-runtime)
- Microsoft Foundry
- Claude Models on Google Cloud (Anthropic managed)
- Claude Models on Google Cloud (Google managed)

**Does the model generation affect error handling?** It can. A response occasionally fails to match its schema, although such cases are rare. Models later than Claude 5.5 can report a mismatch through a stop reason, so a service moving to one of them gains a signal worth reading. Anthropic gives separate guidance for structured outputs on Claude 5.5 and earlier models, and a team staying on one of those models should follow it.